**Q: I just got a Claude Code self-hosted runner up. Where do I point Prometheus? Is there a separate metrics port?**

There isn't a separate port. A runner, the process that executes Claude Code cloud sessions on your hosts, serves Prometheus metrics at `GET /metrics` on the same port that serves its `/healthz` health endpoint. Runner series names start with `claude_code_self_hosted_runner_`, for example `claude_code_self_hosted_runner_active_sessions`.

If you also run the optional autoscaling orchestrator, which starts runners as sessions queue, add it as another scrape target. The orchestrator publishes its own series at `GET /metrics` on the port of its own `/healthz`. Self-hosted environments are in public beta on Team and Enterprise plans.